For an elevator-maintenance dispatch tool, a developer is writing a repair function that runs before every request. Remote diagnostics finish slowly, technicians type notes in the meantime, and some requests fail over block order.

The diagnostics are async tool calls on the Claude Messages API. Each gets a `tool_result` with `status: "running"` first, and a result sent afterward is a late result. The error is `` `tool_result` blocks must come before other content ``, a 400 caused by text or an image ahead of a late result. It has two fixes, so the function needs two branches based on where the content is:

* **Same `user` message as the late result:** move that message's `tool_result` blocks ahead of the content.
* **Its own `user` message right before the late result:** move the content after the results, or drop it.

The second branch exists because the API merges consecutive `user` messages.